# Troubleshooting: “Couldn’t verify access” when you first link a cloud account

**Applies to:** linking an AWS account, a Google Cloud project or an Azure subscription in the Claude Platform Verification Portal.

**Symptom.** You ran the access setup, and the portal reports “Couldn’t verify access”.

**First step.** Give it a minute, and then click **Try again**. A cloud can need that long before the setup takes effect. When the second attempt fails too, read the likely causes that the portal prints beneath the message and go through them. **Back to instructions** brings the setup up again.

**Causes beyond the portal’s list.** Check these when nothing listed matches your case:

- *AWS.* A resource control policy might stop principals outside your AWS organization from assuming roles. Ask your AWS admins whether such a policy is in place.
- *Microsoft Azure.* The Verification Portal gives you two commands to run. If someone assigned the Reader role to Anthropic’s app by a different route, for example in the Azure portal, delete that role assignment. After that, a subscription owner runs the second of the two commands again.

**Coming back later.** Open the account from the **Linked accounts** page and read its status. **Waiting for verification** calls for **Continue verification**, and **Verification failed** calls for **Retry verification**. Under either status, the account has not been linked yet.

**Why a colleague sees something different.** An unfinished attempt is stored only in your own browser until verification succeeds. Other admins see the account as not linked during that time.